**I assumed a cloud account always gets linked from our main Anthropic organization. Does the reason for linking change that?**

The reason decides it, and "main" isn't the test. In Anthropic's Verification Portal, pick the organization by purpose:

- **Linking for a program:** use the organization that has the program or is applying for it.
- **Linking to send user profile IDs:** use the organization that creates your user profiles.
- **Linking for both, with two organizations involved:** ask your Anthropic account team which to use.

The name at the bottom of the portal's sidebar shows where you're signed in. Confirm it first, because you can't move a linked account to another organization yourself.